**New to all this. A teammate at my last job used Claude Docs and Claude Sheets from Claude Code, but at my new company I can't get them to work. We're on Claude for Enterprise with something called ZDR. Is that related?**

Yes. ZDR stands for Zero Data Retention, and when it is enabled for a Claude Code organization on Claude for Enterprise, Artifacts in Claude Code are disabled. Claude Docs and Claude Sheets fall under Artifacts, so they are unavailable in Claude Code too. The reason is storage: their content has to be kept on infrastructure that Anthropic operates. Artifacts in chat conversations and Cowork sessions are a different case, since ZDR does not cover them.